Specific prompts are one way to save context in Claude Code. A detailed prompt gives Claude clear instructions, which reduces how much it has to explore the codebase and reason things out alone. A vague prompt seems smaller, yet it costs more over the long run. The extra exploration and reasoning take up far more of the context window, Claude's finite working memory, than the added words of a detailed prompt would have.